**Pin Agent Skill versions in dev too?**

No, development and testing should use the latest versions. Those environments exist to validate a change before it is promoted to production, so they need to run the newest upload of each Skill.

Production follows the opposite rule and pins each Skill to a specific version. On the Claude API, the difference comes down to `version`: a request that omits it uses the latest version of the Skill. That behavior suits a test environment. In production it means that a new version uploaded by anyone in the workspace immediately changes what agents run. Promote a version from testing after it passes the full evaluation suite and a full security review.